**Q: What should a `plan.md` from Claude Code plan mode look like?**

Claude Academy's AI-native SDLC playbook shows an example for an insurer's claim status panel with four sections: "Files that change", "Order of work", "Risks" and "Proof". An excerpt:

```markdown
## Order of work

1. Add the status endpoint behind existing auth (R1, R2, R3).
2. Panel against the endpoint, with the 60-second cache (R1, R4).
3. Wire into the portal nav.

## Risks

The claims-core API rate-limits at 50 rps; the panel must cache (spec concern 3).
```

R1 to R4 are the numbered requirements in `spec.md`, the approved specification, and concern 3 is a risk that the spec flagged. Those citations let a reviewer check the plan against the spec line by line.